Users can't bring their Claude Enterprise history into Claude Desktop on 3P (Claude Desktop on a third-party provider) until a change is made on each side, because both switches start out off. On the Claude Desktop side, an admin enables the import wizard. On the claude.ai side, someone with the Owner or Primary Owner role opens Organization settings > Data and privacy and switches on "Allow members to export their own data." One switch alone isn't enough, and in a HIPAA-ready organization the claude.ai switch can't be enabled.